**`client.messages.create()` with a tool schema: a Python example**

`client.messages.create()` sends a conversation to Claude and can carry tool definitions with it. The Claude Academy course on Claude with Google Cloud's Vertex AI shows a tool-enabled call in Python in two parts. First, a user message is appended to an empty `messages` list. Second, the call passes `model`, `max_tokens=1000`, the list, and `tools`, which holds `get_current_datetime_schema`, the JSON schema that describes a date and time function.

```python
messages = []
messages.append({
    "role": "user",
    "content": "What is the exact time, formatted as HH:MM:SS?"
})

response = client.messages.create(
    model=model,
    max_tokens=1000,
    messages=messages,
    tools=[get_current_datetime_schema],
)
```